**Q: If I fat-finger an entry in the agent allowlist for the Managed Agents TypeScript MCP server, it refuses to run instead of quietly ignoring it. Do I have that right?**

Yes. In the anthropics/claude-quickstarts server (`managed-agents/mcp-server-typescript`), `ALLOWED_AGENT_IDS` limits which Claude Managed Agents the tools can reach. Its value is a comma-separated list of `agent_…` IDs. On a typo or a stray space-separated value, the server stops with this error:

```
ALLOWED_AGENT_IDS has an entry that is not an agent ID
```

The stop is by design, so that a typo can't pass for a working allowlist. Correct the bad entry, make sure commas separate the IDs, and start the server again.